`BetaToolError` is a type in the Anthropic C# SDK (anthropics/anthropic-sdk-csharp) that gets thrown but isn't a failure, and it sits deliberately outside the `AnthropicException` family that covers what the SDK throws on its own behalf. A tool implementation throws it as a signal. In response, the tool runner, which lives in `Anthropic.Helpers.Beta`, returns content marked `is_error: true` to the model.